A developer maintains a Claude Code plugin for formatting release notes and wants her test cases to show how Claude copes when a certain built-in tool isn't available at all. Adding "don't use that tool" to each prompt changes the prompt she is trying to test.

The `claude plugin eval` command, which runs a plugin against a suite of test cases and scores the results, can take the tool away. To remove a built-in tool from every case in the run, she passes its exact name to `--disallow-tools`. To remove it from a single case, she lists the name in that case's `disallowed_tools` field. Both routes require Claude Code v2.1.299 or later, which `claude --version` confirms.

```bash
claude plugin eval . --disallow-tools TaskStop
```

The target, here `.`, goes before the option, because `--disallow-tools` takes a list and would read a later target as a tool name.